OAuth credentials held in a Claude Managed Agents vault are refreshed automatically. Anthropic performs the refresh, using the refresh token stored in the vault. A vault is where credentials live: they are added with `client.beta.vaults.credentials.create` and attached to a session through `vault_ids`. MCP server authentication goes through vaults in this way, since the agent's `mcp_servers` entries declare only `{type, name, url}`.